A site reliability engineer learns that the handful of Claude agents his company runs on Google Cloud is about to grow into many. He is the one who has to keep watch over them and keep them secure, and he wants a technical session on that subject.

"Claude on Google Cloud: Monitoring and Securing Agents at Scale" is the webinar that addresses it. It belongs to the "Build faster with Claude on Google Cloud" series, which Anthropic and Google Cloud built for developers moving from prototype to production. The webinar is offered on demand, so the engineer does not need to wait for a scheduled date. Its title names both of his concerns, monitoring and security, for agents running at scale.